A platform engineer tries to find each colleague's latest day of Claude use, but his query for one day keeps echoing that same day back. He is reading `last_activity_date` from the Claude API's List User Activity endpoint, available on Claude Enterprise with a `read:analytics` API key. In single-day mode the field equals the requested `date`.

Date-range rollup mode fits his goal. There the field is the latest active day from `starting_date` (inclusive) to `ending_date` (exclusive):

```bash
curl "https://api.anthropic.com/v1/organizations/analytics/users?starting_date=2026-03-01&ending_date=2026-04-01" \
    -H 'anthropic-version: 2026-10-21' \
    -H "Authorization: Bearer $ANTHROPIC_API_KEY"
```

This window covers March 1 through March 31, 2026. The value never falls before the window start, so February activity cannot appear. The field is omitted while last-activity reporting is not enabled for the organization.